**Q: In the initiating-coverage skill from Anthropic's financial-services repo, is the financial section of the final report just pasted in from the model spreadsheet?**

No. The skill belongs to the equity-research vertical plugin, and its Task 5 (Report Assembly) builds the final DOCX report in phases. Phase C covers Section 3, Financial Analysis, on pages 18-30, and the workflow says it "requires NEW WRITING interpreting quantitative data."

The spreadsheet is still the foundation. Claude is told to use the XLSX skill to read the Excel financial model produced in Task 2, let those figures inform fresh analytical prose, and use the DOCX skill to turn the Excel data into Word tables. The tables carry the model's numbers over, while the text around them is written during Phase C.